`Invalid claude_gen_file_id format` is the 400 error that the Compliance API's generated-file download and metadata endpoints returned, through a bug, for IDs starting with `claude_file_` until December 11, 2026. The December 28, 2026 release notes gave two recovery paths to anyone who received it. If the rejected IDs are still on hand, retry them. If they were not kept, export the chats again and download whichever files are missing.